**Feature specification: collapsed command output in an editor panel backed by Claude Fable 5.1**

**Background.** The panel runs shell commands for the agent and folds their output to a few lines. Unless it is told about this, Claude Fable 5.1 might run a command to "show" the user a result that the panel never displays. Claude Fable 5.1 also writes fewer updates by default in long tool-calling turns than Claude Fable 5, especially at higher effort and in longer chains, so a user could wait minutes and then read a message about the last step only.

**Requirement 1.** Whenever the harness returns tool output that the panel hides, it follows that output with a turn-scoped system message. This is a `role: "system"` entry in `messages` with `clear_at: "next_user_message"`, a beta feature that needs the `mid-conversation-system-clear-at-2026-08-21` header. The text is:

```text
Only you see that command's output — the user's terminal shows at most a few lines of it. If the user needs to read any of it, put it in your reply.
```

**Requirement 2.** History stays append-only. Earlier turns, including earlier copies of the note, are sent back unchanged. Append-only history is also the fix for requests that fail with `bound to a different conversation`.

**Requirement 3.** If updates remain too few after the client receives progress updates and the prompt holds nothing that suppresses narration, the system prompt gains this line for human-in-the-loop sessions:

```text
Before you start, say in a line what you're about to do; brief updates while you work help the user follow along. Close with a short recap that stands on its own — what you found, what you did, and what's next — so a reader who only sees the last message has the full picture.
```